The Claude Community Ambassadors program is described by Anthropic in terms of three profiles. Community builders organize meetups, lead local groups, or hold a visible presence on Discord, Reddit or X. Technical users have hands-on experience with Claude Code or Claude Cowork and can help others get started and go deeper. Claude advocates are excited about Claude and Anthropic's mission, help others learn and give honest feedback.